**Before I define types for my parser: is the response from `GET /v1/compliance/activities` a bare array, and is the user's email a top-level field?**

Neither. The Compliance API Activity Feed returns an object whose `data` array holds the activities, alongside the paging fields `has_more`, `first_id`, and `last_id`. The email is nested under `actor`. A `claude_chat_created` entry inside `data` looks like this:

```json
{
  "id": "activity_01DeFgHjKmNpQrStUvWxYzAb",
  "created_at": "2026-04-10T08:09:10Z",
  "organization_id": "org_01Wv6QeBcDfGhJkLmNpQrSt8",
  "organization_uuid": "abcdef01-2345-6789-abcd-ef0123456789",
  "actor": {
    "type": "user_actor",
    "email_address": "user@example.com",
    "user_id": "user_01TuVwXyZaBcDeFgH2JkLmN4",
    "ip_address": "192.0.2.34",
    "user_agent": "Mozilla/5.0..."
  },
  "type": "claude_chat_created",
  "claude_chat_id": "claude_chat_01CdEfGhJkMnPqRsTuVwXyZa",
  "claude_project_id": "claude_proj_01KGp4eZNug9ri4kE35RSppq"
}
```

Notice the two `type` fields: the outer one is the activity type, and `actor.type` (here `user_actor`) identifies the kind of actor.